Every morning, a developer at a textile manufacturer messages the vendor of its Claude-based procurement assistant to ask whether Anthropic has decided yet. The rest of the rollout is on hold until an answer arrives.

The information is closer to hand. For an application to Enterprise Frontier Safeguards (EFS, in beta) made from a vendor's link, the application's page in Anthropic's Verification Portal shows when to expect a decision. It also lists anything the applicant needs to answer or try again, which makes it worth checking during the review. The decision itself comes by email from Anthropic, and review can take several weeks. Those weeks are usable: a company that plans to use EFS should prepare for the program requirements now, because they can take time to meet and the company confirms them when it turns EFS on.